**Matching a 403 or 503 to its External Storage error code**

HTTP status 503 on a request to activate an organization's storage bucket in the Claude API can carry the code `authorization_check_unavailable`, while HTTP status 403 on the same request can carry `sandbox_egress_restricted`. A client finds either code by reading `error.details.error_code` in the body. These two pairings belong to the beta Activate External Storage method, whose remaining specific codes all use status 400. The API's general HTTP errors remain possible on this method too.